**`tools` and `messages` for an async call (Anthropic Python SDK)**

`client.messages.create` takes the custom tool and the wait tool together in `tools`. In `messages`, `toolu_01` has two results: a running one, then a final one without `status` that shares a `user` message with the answer to `wait`.

```python
client = anthropic.Anthropic()

response = client.messages.create(
    model="claude-opus-5-6",
    max_tokens=1024,
    tools=[
        {
            "name": "run_tests",
            "description": "Run the test suite of one package. A run takes minutes.",
            "input_schema": {
                "type": "object",
                "properties": {"package": {"type": "string"}},
                "required": ["package"],
            },
        },
        {"type": "wait_20261101", "name": "wait"},
    ],
    messages=[
        {"role": "user",
         "content": "Run the tests of the api package and tell me what failed."},
        {"role": "assistant", "content": [
            {"type": "tool_use", "id": "toolu_01", "name": "run_tests",
             "input": {"package": "api"}}]},
        {"role": "user", "content": [
            {"type": "tool_result", "tool_use_id": "toolu_01",
             "content": "Started job 12. The tests are still running.",
             "status": "running"}]},
        {"role": "assistant", "content": [
            {"type": "text", "text": "The tests are running."},
            {"type": "tool_use", "id": "toolu_02", "name": "wait", "input": {}}]},
        {"role": "user", "content": [
            {"type": "tool_result", "tool_use_id": "toolu_02",
             "content": "A result arrived."},
            {"type": "tool_result", "tool_use_id": "toolu_01",
             "content": "227 passed, 1 failed: test_login"}]},
    ],
)
```

The model must support async tools.